The conversation-analysis and document-analysis agents are both part of Brand Voice, a plugin in the Claude marketplace. The conversation-analysis agent analyzes sales call transcripts to extract brand voice patterns, messaging effectiveness and tone variations. The document-analysis agent analyzes brand documents to extract voice attributes, messaging, terminology and examples.